**A visibility toggle sold as two other things**

The developer of a chemistry lab-report checker on `claude-opus-5-5` drafts a settings page with two promises. Students who hide the reasoning will "use fewer credits", and teachers who show it will see "everything the model thought". Both labels need rewriting.

On the Claude API, thinking is the work Claude does before answering, and the `display` value governs how much of it a developer sees. Its reach ends there. The full thinking is charged whichever `display` value is set, so hiding it with `"omitted"` saves no credits. No value returns the raw thinking either: the text in a thinking block is a summary written by a different model.

Accurate labels would be "hide reasoning summary" and "show reasoning summary". The real benefit of `"omitted"` is speed, since a streamed answer can start sooner when no thinking text precedes it.